A systems administrator at a mid-sized publisher has just configured Claude Desktop on third-party (3P) to send session activity to the company's OpenTelemetry collector. Two items remain on her checklist. Her manager wants the records kept as files, and she wants to confirm on an editor's laptop how conversation content is being handled by the export.

Both are possible with the export to an organization's own collector. She can store the logs in files, and she can check content capture on a device. Content capture is the part of the export that carries content. That content goes only to the configured `otlpEndpoint`, and Anthropic does not receive it. The export as a whole runs independently of the crash reports and product analytics that the app sends to Anthropic by default.